Economic growth and employment are the two routes by which Anthropic believes AI adoption among small businesses could bring significant public benefit. The company cited that belief, when it released new Claude for Small Business workflows and integrations in the fall, as its reason for working with organizations that support entrepreneurs and small business owners. The group at Anthropic that does this work is the Beneficial Deployments team.